A product lead for a Claude-based real-estate listing chatbot asks which of four prompt variants is ahead and why. The developer's notes describe only the latest experiment, so she can't answer without rereading everything.

The `/claude-api hillclimb` eval loop keeps that answer in `narrative.md`. The file is a model-authored running executive summary of every harness change and its effect so far, covering all rounds and not just the latest. It is one short paragraph, written by reading all the `vN/change.md` rationales, which explain each round's change, and all the `vN/summary.json` results, which hold each round's aggregate scores. The paragraph says which variant is currently winning and explains why in terms of the changes. A typical sentence reads: "v4 has the best recall, but v3's prompt tightening traded a little recall for precision and nets the higher overall score."